The Pigment connector, which lets users analyze data from a Pigment workspace inside Claude, names its intended users in its Claude marketplace listing. The listing calls it "Ideal for finance teams, analysts, and planners who need quick insights from their planning data to make informed decisions."